Halfway through a session, users of a language-practice app can tap a button that says "Correct my grammar more strictly." The app handles this by rewriting the system prompt, and earlier reasoning from claude-haiku-5-5 then fails validation.

Models with preserved thinking run a prefix check, comparing earlier thinking blocks with the conversation that produced them. Changing `system` or `tools` can invalidate thinking in turns kept after a Claude API compaction block (beta, header `compact-2026-09-04`). The alternative is to leave both fields alone and append the change to `messages`. This works for a new instruction and for a change to the available tools.

For an instruction, the developer adds a mid-conversation system message directly after the new `user` message:

```json
{"role": "system", "content": "Correct every grammar mistake from now on."}
```

The top-level prompt and tool list stay identical, and the kept turns are untouched.